The project-artifact skill (anthropics/claude-plugins-official) tells Claude to summarize and link a project's design doc or spec on the status page rather than replace it. If that document is a `claude.ai/code/artifact/...` page, Claude reads it with WebFetch. The skill also covers build flags: when the change ships behind one, Claude finds it in the repo's feature-flag system and puts it in the page's status banner.